Thirteen endpoint operations, spread over 11 path templates, make up the Zoom Clips API inventory, and they are grouped under 7 tags. Clips and Upload are the largest groups with 3 operations each, Comment and Transfer have 2 each, and Collaborator, Download and Single have 1 each. These counts appear in `clips.md`, the Clips reference of the partner-built Zoom plugin for Claude.